Rewording a coordinator's `system` prompt in Claude Managed Agents (beta), for instance to say when it should start a workflow run, raises a question: will its multiagent settings be wiped if the update doesn't repeat them? They won't. The stored configuration, dynamic workflows setting included, remains fully intact. The condition is that the `agents.update()` request doesn't include the `multiagent` field at all.